**Our standard-speed traffic on a Claude model is fully ramped up. Can I flip it all to `speed: "fast"` and expect the same headroom?**

Don't count on it. A ramp limit caps how fast your organization's token usage on a model can grow, and the Claude API gives fast mode (requests with `speed: "fast"`) its own ramp limits. They are separate from the ramp limits for standard-speed usage of the same model, so shift traffic to fast mode gradually.

Two more points affect your plan. Ramp limits can apply to any model, so no model is safe to treat as exempt. Input tokens and output tokens are also counted separately, which means a sharp rise in either one can produce a 429 error.